Quarterly report exports in Fatima's accounting product often run for ten minutes. She wants customers to be able to ask Claude for one, but claude.ai and Claude Desktop allow 240 seconds per tool call. Her first idea was to chop the export into many small pieces by hand.

MCP tasks fit this case. An MCP server is the service that gives Claude access to a product, and Claude users see it as a connector. When one of its tools starts a job that can outlast the tool call timeout, such as a report export, the server can use MCP tasks to accept the job and report its result later. Fatima's export tool would accept the request first and deliver the outcome after the export finishes. She should also check Anthropic's list of where a connector call can become a task, which covers cloud sessions and claude.ai chats.